Two discounts can apply to the same bulk Claude job. When many requests in the Message Batches API share a long block of content, such as a common system prompt, reusing that block from a cache may cut spending and processing time beyond what batching already saves. The savings aren't guaranteed per request, since batched requests are handled concurrently and asynchronously and hits are therefore best-effort. The feature that provides this second, stackable discount is prompt caching, enabled with `cache_control` blocks.